A parking-app company has an existing Google Kubernetes Engine (GKE) cluster and wants it to host isolated pods where agents test pricing scripts. The developer needs to know whether the cluster is new enough and what to switch on.

Self-hosted Claude Managed Agents relies on the Agent Sandbox add-on for GKE, whose minimum version is GKE 1.35.2-gke.1269000. For a new install of the latest release, upgrade to 1.36.3-gke.1767000 or later first if that is possible. Then enable the add-on:

```bash
gcloud beta container clusters update <cluster> --enable-agent-sandbox
```

Should the add-on turn out to be enabled already, check whether a migration is needed. That check applies even to a cluster with no sandboxes in it. A cluster that stays below 1.36.3-gke.1767000 also needs automatic upgrades held, with the sandboxes migrated before the hold ends.